**Handoff note: checking the prompt-caching rollout while I'm away**

Priya, the caching change for our Claude API document reviewer goes live on Monday (illustrative scenario). Here is how to judge it with the Usage and Cost Analytics API.

**Tokens.** Rows from `GET /v1/organizations/analytics/usage` carry what you need. Weigh `cache_read_input_tokens` against `uncached_input_tokens` for the real cache hit rate. Cache writes arrive as two separate counts, `cache_creation.ephemeral_5m_input_tokens` and `cache_creation.ephemeral_1h_input_tokens`, and generation is in `output_tokens`.

**Money.** On `GET /v1/organizations/analytics/cost`, choose the grouping by the question:

- `token_type` expresses the cache split in dollars, which is the view this rollout is about.
- `cost_type` breaks out `web_search`, `code_execution` and `session_usage` as rows of their own, so those charges stay distinct.
- `service_tier` shows what already batches.

**While you're there.** The hit rate is one of four things a measured profile answers outright. The others are the volume already on the batch tier, the input/output balance, and the concentration of spend by model, key and workspace. Please record all four. If the subsidiary asks for the same report, note that theirs is a Claude Enterprise organization: it has no split by service tier, key or workspace, so the batch, key and workspace answers are closed to them.

**One thing could void the result.** Confirming savings after cutover is a read about our project alone. Check that no other project has been using the reviewer's API key. If one has, its traffic is blended with ours, and a drop or rise in spend can't be attributed to the caching change.